Finding what a single clause says now does not require reading about amendments that never touched it, so those are omitted altogether. The report starts with an exact quote of the original wording and a one-sentence explanation in plain English. For every amendment that altered the clause, it quotes the prior text under "Was" and the replacement under "Now," adding a sentence on practical effect. It then gives the "Current controlling language," identified by section, originating document and date. This format is the provision trace, Mode 2 of amendment-history in Anthropic's claude-for-legal commercial-legal plugin.